**Question:** I've found Settings in the Claude app on my Android phone. Which button gets me the Pro plan?

**Answer:** Look for a card titled "Want more Claude?" and tap "Upgrade" on it, then tap "Pro." That is the usual route to Claude Pro in Claude for Android. Next you pick monthly or annual billing and tap "Get Pro plan." One exception applies: if your Settings page shows a "Claude Pro" card in place of "Want more Claude?", tap the button on that card that starts with "Get Pro plan," which takes you directly to payment.